**Claude Code self-hosted environments: the basic model**

A Claude Code cloud session is any session that runs somewhere other than the developer's machine. Developers can start one from claude.ai, from the mobile and desktop apps, from the terminal with `claude --cloud`, or through cloud scheduled tasks. By default, these sessions execute on Anthropic's infrastructure.

A self-hosted environment changes where that execution happens. The same cloud sessions run inside your organization's network, on infrastructure that your organization operates. Apart from the feature's listed limitations and known issues, the developer experience stays the same. Self-hosted environments are in public beta for Team and Enterprise organizations and are off by default.

Three parts are required:

1. The **environment** is a named destination to which cloud sessions can be sent. Your organization creates it in claude.ai admin settings, and it groups a set of runners.
2. The **runner** is a program that runs on hosts inside your network and executes the sessions. Anyone who has operated a self-hosted CI runner will recognize the idea.
3. The **session** is one Claude Code task that a developer started.

Developers meet the environment at the moment they start a cloud session. The session-start UI shows an environment picker, which lists the Anthropic-hosted environments next to any that the organization has created. Choosing a self-hosted entry sends the task to your own compute. An environment is set up once, and it then appears in the picker on every supported surface.